Release notes are compared at the level of a version, which raises a question when the object you are checking in Claude Platform's Plugins API is a plugin: which version's notes count? After a failed upload, you may be trying to learn whether a plugin came from your attempt. Fetch the version whose ID the plugin gives in `latest_version_id` and look at `release_notes` there. Should that value be `null`, treat the plugin as someone else's.